The 2× write price of the 1-hour TTL (time-to-live) in Claude prompt caching pays off in one window only: when requests sharing a prefix start 5 to 60 minutes apart. Typical cases are a user who replies after 20 minutes, and an agentic side-task or generation that runs past 5 minutes between cache reads. On Claude Fable 5.2, Claude Fable 5.1 and their Mythos counterparts, keep-alive refresh requests on the 5-minute TTL usually cost less even in this window.

```json
"cache_control": {"type": "ephemeral", "ttl": "1h"}
```